An inventory-forecasting team uses Claude Platform on AWS and exports traces to its own collector. To keep strangers out, an engineer noted the addresses of the first few deliveries and told the firewall to admit only those. Some time later the traces stopped, with nothing changed on the team's side.

On Claude Platform on AWS, the IP addresses from which OpenTelemetry span deliveries originate can change, so an IP allowlist is the wrong control. Deliveries should be authenticated by a request header. A telemetry destination, the record that holds the OTLP endpoint URL and its credentials, accepts headers when it is created, for example:

```python
headers={"authorization": "Bearer YOUR_OBSERVABILITY_API_KEY"}
```

The team removes the address rule and has its endpoint verify that header on each request. If the value is wrong, the Console's **Delivery** column shows **Failing**, typically with a 401 or 403 error.